**How to take Claude Code's work from finished code to a commit**

In Claude Code's Explore, Plan, Code, and Commit workflow, Explore supplies project context and Plan yields the plan of action by which Claude measures success. This how-to picks up in the last two steps. Code is the exchange between you and Claude until you settle on the final outcome, and Commit is where the code gets reviewed and pushed, which clears the way for the next feature.

1. **Validate during the Code step.** Provide a test suite so that Claude can check its work against it continuously. You can also ask Claude to write the tests. Before relying on the suite, make sure it is a dependable source of truth, because unreliable tests can give false positives.

2. **Test the changes yourself.** Move on only when you have tried the result and are happy with it.

3. **Run a subagent code reviewer before committing.** The main agent, the one you worked with throughout the session, may carry bias from that session. A subagent comes to the codebase with a fresh pair of eyes and does not carry that bias.

4. **Ask for the commit message.** Once the review is done, have Claude generate a message in your style. A request might read:

```
Generate a commit message for these changes in my style.
```

5. **Commit and push.** Then start the workflow over with Explore for whatever comes next.